# Annotated terminal session: closing keys that a restore reopened

After a database restore, a self-hosted Claude Managed Agents deployment holds its agents, environments, vault credentials, and sessions exactly as the backup captured them. Later edits must be made again, such as re-archiving an agent. Environment keys, the credentials that workers authenticate with, rewind too: keys revoked since the backup are accepted again, and keys created since then have vanished. The commands below handle the revoked ones.

First, find the environments to inspect:

```bash
ant beta:environments list
```

*Every ID in the output needs its own pass through the next two commands.*

```bash
echo "$ANTHROPIC_API_KEY" | ./cma-server-admin list-keys \
  -base-url http://127.0.0.1:8400 -env env_01595EKxaaTTGwwY3kyXdtbs \
  -key-file - -all
```

*The working directory is the top of the old release's archive. The `echo` pipe supplies the API key and pairs with `-key-file -`. The server address goes in `-base-url`, and the `env_...` ID goes in `-env`. Include `-all` when listing.*

```bash
echo "$ANTHROPIC_API_KEY" | ./cma-server-admin revoke-key \
  -base-url http://127.0.0.1:8400 -env env_01595EKxaaTTGwwY3kyXdtbs \
  -key-id etok_01AbCdEfGhIjKlMnOpQrStUv -key-file -
```

*Apart from the subcommand name, only `-key-id` is new, and `-all` is gone. `-key-id` takes the ID of the key to revoke, which starts with `etok_`. Run the command once for each key that you had revoked after the backup.*

The third subcommand, `mint-key`, follows the same pipe-and-flags pattern and covers the opposite case, in which a key that you created for your own workers is missing.